# Allow, deny and need_body compared

The decider is the external process that `srt-proxy`, the HTTP proxy of Anthropic Sandbox Runtime, asks about each request. Version 1 of the protocol gives it three kinds of verdict.

```json
{"t":"verdict","id":7,"action":"allow","removeHeaders":["x-api-key"]}
{"t":"verdict","id":7,"action":"deny","status":451,"reason":"not here"}
{"t":"verdict","id":7,"action":"need_body","max":1048576}
```

| | `allow` | `deny` | `need_body` |
| --- | --- | --- | --- |
| Effect | The request is forwarded. | The client is answered and nothing is dialled. | The proxy sends a `body` frame. |
| Fields | `removeHeaders`, `setHeaders`, `cred`, `credential` | `status`, optional `reason` | `max` |
| Bounds | No framing header may be set or removed. | `status` runs from 400 to 599. | `max` runs from 1 byte to 32 MiB. |
| Settles the request | Yes | Yes | No, an allow or deny follows. |

An allow can reshape the request before it leaves. Header names match without regard to case, and `-`, `_` and `.` are interchangeable, which means a removal covers every spelling that the client used. The untouchable framing headers are `host`, `content-length`, `transfer-encoding`, `connection`, `upgrade`, `te`, `trailer`, `keep-alive` and `proxy-connection`. Credential headers may be set only by way of `cred` and `credential`.

A `need_body` postpones the decision. The proxy returns at most `max` bytes of the body as base64 in `data`, and it includes `cut` when the body ran past `max`. Each request gets one such verdict, and asking twice breaks the protocol.

Deny is the one verdict available in the middle of that exchange. While the proxy is still reading the body, the decider may end the request with a deny and may do nothing else.